**Code review: a script that fetches a Claude Tag Bundle Domain**

The change adds a shell script that reads one Bundle Domain, a network rule of a Claude Tag Bundle, using the Claude API's beta organization endpoint Get Bundle Domain. The submitted version:

```bash
curl -s -o /dev/null -w '%{http_code}' \
    https://api.anthropic.com/v1/organizations/claude_tag/bundles/$DOMAIN_ID/domains/$BUNDLE_ID \
    -H "Authorization: Bearer $ANTHROPIC_API_KEY"
```

**Comment 1: the identifiers are swapped.** The route is `GET /v1/organizations/claude_tag/bundles/{bundle_id}/domains/{domain_id}`. The `capp_` identifier of the Bundle belongs after `bundles/`, and the `apr_` identifier of the rule belongs after `domains/`.

**Comment 2: the body is discarded.** Sending output to `/dev/null` throws away the rule on success. On failure it also loses the specific error code, which is the value of `error.details.error_code` in the response body. Keep the body, and remember that the method can return the Claude API's general HTTP errors as well.

**Comment 3: two headers are left out.** Both `anthropic-version` (a string) and `anthropic-beta` (an array of AnthropicBeta values) are optional on this endpoint. Anthropic's example request sets them to `2026-10-21` and `experimental-claude-tag-2026-10-21`, and I suggest matching it.

Revised version:

```bash
curl https://api.anthropic.com/v1/organizations/claude_tag/bundles/$BUNDLE_ID/domains/$DOMAIN_ID \
    -H 'anthropic-version: 2026-10-21' \
    -H 'anthropic-beta: experimental-claude-tag-2026-10-21' \
    -H "Authorization: Bearer $ANTHROPIC_API_KEY"
```

The bearer-token line was already correct and is unchanged.